In a repository where subdirectories have their own Claude Approvals policy files, proximity decides which one governs a changed file. The closest enforcing policy file is chosen, provided that it covers the file and holds an applying rule with a `verdict` key. Its applying rules are used, each giving either its own verdict or that of its first `override` whose condition is true. A rule in a higher policy file, such as the root `.claude/approvals.yml`, joins them if it applies to the file and carries this marker:

```yaml
    nested: inherit
```